**I've been reading Claude's answer with `.content[0].text` in jq. A reviewer flagged it. What's the preferred filter?**

Pick the block by its type instead of its position. In a Claude Messages API response, `content` is an array of blocks, and each block has a `type` field. This filter walks the array, keeps blocks whose type is `"text"`, takes the first one and returns its text:

```bash
echo "$response" | jq -r 'first(.content[] | select(.type == "text")).text'
```

Here `response` holds the JSON body captured from cURL, and `-r` removes the surrounding quotes. The `first(...)` wrapper limits the output to one block, so any later text blocks are left out. Use `.content[] | select(.type == "text") | .text` when you want them all.